Looking for a separate web port on a self-hosted Claude Managed Agents server turns up nothing, because the server's webpage and its API requests share one address and port. Whoever can connect there may load that page with no credential at all, yet no action on it works until they have signed in with your identity provider. This webpage is the console. It is enabled by default, and operators who don't want it served can turn it off.